A customer support lead has inherited a collection of help videos recorded by several colleagues. Nothing is grouped, the longer videos are hard to navigate, and she can't quickly find the one about account setup.

Since the videos sit in Tella, the Tella connector for Claude lets her put the library in order from a chat. Tella's listing in the Claude marketplace names organizing as a key feature: a user can search videos and manage playlists, tags, chapters and thumbnails. She can ask Claude to search for the account setup video, gather related videos into a playlist, tag them by topic, and manage the chapters on the long ones. Each step is a plain-language request, which works because the connector brings the entire Tella library into Claude.